`anthropic.messages.batches.list(limit: 20)` returns a page object in the Anthropic Ruby SDK. The message batches on that page are in `page.data`, so the first batch's ID is `page.data[0].id`. To move through pages by hand, process the data, stop when `next_page?` is false, and otherwise replace the page with `next_page`.

```ruby
anthropic = Anthropic::Client.new
page = anthropic.messages.batches.list(limit: 20)
loop do
  page.data&.each { |batch| puts(batch.id) }
  break unless page.next_page?
  page = page.next_page
end
```